The built-in Auto mode safety check, which reviews Claude's actions when the model provider doesn't, ends on February 16, 2027. After that date, Claude Desktop on 3P sessions on Microsoft Foundry that get the provider's review work as before. An action that needs a review and doesn't get one either waits for a user's approval or doesn't run.